**Which slash commands carry over from the terminal to the Claude Code cloud**

Someone moving from Claude Code in a terminal to a session on cloud infrastructure can sort the built-in commands by how they work. A command whose result is text output is supported in a cloud session. A command that can only run inside the terminal interface is unavailable there. One example of the terminal-only kind, and so a command that a cloud session can't run, is `/resume`.